Advisor strategy is the name for a Claude Platform multimodel design in which a second model advises the model doing the work. Anthropic's tests found no saving in it. On a coding benchmark the cost was about 2.1 times that of the model alone, and each attempt made about 1.4 extra calls. The quality results were mixed: coding improved by a small amount that may be chance, and chart reading got worse.